A missing **Workspace geo** field in the Claude Console is expected on one Google Cloud offering. There, the geography for data at rest and for endpoint processing (such as image transcoding and code execution) is not configurable, and all workspaces use `"us"`. The platform that behaves this way is Claude Models on Google Cloud (Anthropic managed).